**Q: TypeScript Agent SDK: what's the exact options shape for telling the agent it has Slack, GitHub and Jira tools it can look up?**

Set `systemPrompt` in the `options` you give to `query()`, as an object with `type`, `preset` and `append`:

```typescript
options: {
  systemPrompt: {
    type: "preset",
    preset: "claude_code",
    append: "You can search for tools to interact with Slack, GitHub, and Jira."
  }
}
```

Here `preset: "claude_code"` selects the preset prompt, and the `append` string is added to it without replacing it. The sentence supports tool search, the Claude Agent SDK feature that keeps tool definitions out of the context window until the agent searches for them, by giving the agent context about which kinds of tools are available. Swap in the categories your own tools cover.